# Pull request review: a ticket labeler upgraded to Claude Fable 5.2 (Python)

The pull request upgrades a small Messages API job that labels support tickets. These are its request parameters after the change:

```python
params = {
    "model": "claude-fable-5-2",  # was "claude-fable-5-1"
    "max_tokens": 20,
    "system": "Label the ticket. Answer directly without deliberating.",
    "messages": [{"role": "user", "content": ticket_text}],
}
```

**Comment 1, on `model`: approved.** Replacing `claude-fable-5-1` with `claude-fable-5-2` is correct for the Claude API. (Amazon Bedrock takes an inference profile ID such as `global.anthropic.claude-fable-5-2`.)

**Comment 2, on `system`: remove the second sentence.** Claude Fable 5.1 usually followed that line. In Anthropic's testing, a line of this kind didn't prevent Claude Fable 5.2 from thinking at `medium` effort and above, and this request sets no effort, so it runs at the default, `high`. If the job should think less, lower the effort level.

**Comment 3, on `max_tokens`: blocking.** A limit of 20 depended on the prompt line keeping Claude Fable 5.1 from thinking. Thinking tokens are counted against `max_tokens`, so Claude Fable 5.2 can use up the allowance while reasoning. The response would then hold a `thinking` block, no label, and `stop_reason: "max_tokens"`. Raise the limit so that thinking and the label both fit, or pick a lower effort level.

**Comment 4, on deployment: check capacity first.** Claude Fable 5.1 and Claude Fable 5 draw on one shared rate limit. Claude Fable 5.2 has a separate limit of its own, so look it up before production tickets are sent to the new model.